**I normally call `client.messages.create` in Python. What changes if I want adaptive thinking with invalid blocks dropped, and how do I read back what the API did?**

Use `client.beta.messages.create` in the Anthropic Python SDK, pass the beta name in `betas`, and nest the option under `block_binding`:

```python
import anthropic

client = anthropic.Anthropic()

response = client.beta.messages.create(
    model="claude-opus-5-6",
    max_tokens=16000,
    thinking={
        "type": "adaptive",
        "block_binding": {"prefix_mismatch_behavior": "drop_block"},
    },
    messages=[{"role": "user", "content": "Is 391 a prime number?"}],
    betas=["thinking-binding-controls-2026-08-01"],
)

print(len(response.input_transformations or []))
```

`"drop_block"` makes the Claude API remove thinking blocks that fail the prefix check, which verifies that `system`, `tools`, and earlier messages are unchanged since Claude Opus 5.6 produced each block. This example prints 0: it's a first turn, so no earlier thinking is sent back and `input_transformations` is empty. Dropping blocks on later turns can cost more.